**Must a human decide every paused tool call in Managed Agents, or may my code make the decision?**

Either is acceptable. When a tool call in a Claude Managed Agents session pauses with `"evaluated_permission": "ask"`, you can put the question to a person or apply a rule of your own. The verdict goes in the `result` field of a `user.tool_confirmation` event, which takes `allow` or `deny`.

Two limits apply. When nobody is watching the run, deny the paused call. And answering `allow` to every paused call is never the right rule. A denial, posted to `/v1/sessions/$SESSION_ID/events` with the `managed-agents-2026-04-01` beta header, looks like this:

```json
{
  "events": [
    { "type": "user.tool_confirmation", "tool_use_id": "sevt_abc123", "result": "deny" }
  ]
}
```